**Q: We like Claude Fable 5.2's answers, but we want the text to arrive sooner, and we're willing to pay more. Must we switch to a different model?**

You can stay on the same model by using fast mode. This feature delivers faster output from Claude Fable 5.2 (`claude-fable-5-2`) in Messages API requests. The trade-off is cost: fast mode comes at premium pricing. For comparison, the model's base prices are $8 per million input tokens and $40 per million output tokens.

Since you've said a higher price is acceptable, fast mode matches your need for Messages API traffic. A separate control, the effort parameter, also affects latency on Claude Fable 5.2, along with thinking depth and cost.